**Signing in to Claude's Office add-ins with nothing to paste back**

A user who signs in to a Claude Office add-in with a Claude account sees a one-time code in the task pane and approves the sign-in at `claude.ai` in a browser. There is no value to copy back into Office afterward. While the user approves, the add-in waits, and it then collects access and refresh tokens directly from the token endpoint on `claude.ai`. The host `pivot.claude.ai` handles neither a code nor a token along the way. This redirect-free flow is the OAuth 2.0 device authorization grant (RFC 8628).